**Pretrained LLMs compared with Claude**

A pretrained large language model (LLM) is first trained on unlabeled text. Such a base model is not inherently good at following instructions or answering questions. Claude differs because it has had additional training and fine-tuning, including RLHF (reinforcement learning from human feedback), which makes it more capable at various tasks. This contrast appears in an evaluation answer in the Claude Cookbook guide "Retrieval augmented generation" (July 2, 2024).